**Q: I assumed the VS Code extension has its own version numbering, separate from Claude Code. How do I tell which Claude Code version the extension is actually running?**

The numbering isn't separate. The Claude Code VS Code extension bundles Claude Code, and the extension's version number matches the version of Claude Code bundled with it. Once you know the extension's version, you know the bundled Claude Code version too, with no conversion needed.

This helps when a button or command is missing. Features and commands have minimum versions, so you can compare the extension's number against the minimum for the feature you want. If your number is lower, update the extension in VS Code's Extensions view.